**`mode` in Claude Approvals**

`mode` is an optional key in the Claude Approvals policy file, `.claude/approvals.yml`, which sets who has to approve a pull request. At the top level it accepts `enforce` or `observe`, and a file that omits it is in `enforce`. With `observe`, Approvals shows what the rules would decide, and the setting applies to every rule in the file. An individual rule can have a `mode` key too, with the same two values and the file's value as its default. Only an enforced rule applies to or covers a file.

```yaml
version: 1
mode: observe
```